**Q: Walk me through what a sweep does in the privacy-legal policy-monitor skill.**

In sweep mode, the skill from anthropics/claude-for-legal first tells Claude to read three things from `~/.claude/plugins/config/claude-for-legal/privacy-legal/CLAUDE.md`: the outputs folder path, the policy document and the last sweep date. Claude is then to scan the outputs folder for files added since that last sweep.

From each output it extracts the approved practices and diffs them against the current policy commitments. For every gap found, the instructions are to quote the current policy, describe the gap and draft suggested language. The final step is to update the Last policy sweep date in the same config file, which is the date the next sweep reads.